**Sign in with Amplitude** is the button at the bottom of the connect form for the sign-in route of Claude Tag's Amplitude connector. Clicking it opens a sign-in window, where the admin signs in as the dedicated Amplitude user created for the connector and approves access. When the sign-in completes and the window closes, the connector is saved. Amplitude's connector page then opens and shows the new credential marked **New**.